**Why a Claude Code review finding has no "Important" tag**

An unlabeled finding in a Claude Code review should not be read as minor: a finding with no label is important. For that reason the word "Important" was removed as a label on December 14, 2026, in Claude Code 2.1.347. That version instead put labels on two kinds of finding, those about security and those about your `REVIEW.md`. The change applied to the output of the `/code-review` command.